**An OpenShell rule that lists no binaries**

A rule with no binaries is read in two ways by NVIDIA OpenShell's tools. The prover takes it as no program, so it proves inside any ceiling, while `openshell policy update` calls it "any binary". On a live 0.1.2 sandbox it matched no program: curl and a copy of curl were both denied, and listing curl on the same endpoint let curl through. That behavior rests on `require_binary_identity`, so `Enforced` in the openshell-policy reference (anthropics/claude-quickstarts) answers `unsupported` for such a rule unless the boundary holds it too.